An agricultural sensor platform lets Claude script lookups across many fields. Its backend currently guesses whether Claude is waiting for readings by scanning the reply text for phrases like "I'll check," which misfires often.

Programmatic tool calling on the Claude API, where Claude's code calls your tools from a code execution container (tool version `code_execution_20260120` or later), gives structured signals instead. Inspect `stop_reason` and the `caller` field of every `tool_use` block, which records how the tool was called. The code is paused for you when `stop_reason` is `"tool_use"` and a block's `caller` names a code execution version. The relevant parts look like this:

```json
{
  "content": [
    {
      "type": "tool_use",
      "id": "toolu_def456",
      "name": "query_database",
      "input": { "sql": "<sql>" },
      "caller": {
        "type": "code_execution_20260120",
        "tool_id": "srvtoolu_abc123"
      }
    }
  ],
  "stop_reason": "tool_use"
}
```

A `caller` of `{ "type": "direct" }` marks a traditional call made outside code.